`inbox-manager` is a skill (a set of instructions for a specific task) in Claude's Small Business plugin. It sorts the inbox, tells the user what needs them and drafts replies in the user's voice. The tools it uses are Gmail, Google Calendar, Microsoft 365, Notion and Slack. The plugin requires a Pro, Max, Ultra, Team or Enterprise plan.